**`tags.claude_apps` grouping: check limits first**

`tags.claude_apps` is the Usage and Cost Analytics API grouping that reports by tag across projects, chats and sessions, and it comes with limits. Review them before changing a request's range or adding another dimension. A report that uses chat and session tags is also subject to the considerations for a report by project tag. These reports are in beta for eligible Claude Enterprise organizations.